**Programmatic tool calling: the ten-tool illustration**

Programmatic tool calling lets Claude invoke tools from code in a code execution container (`code_execution_20260120` or later) and pass back only the final output. A rough example shows the scale of the effect on the Claude API: calling 10 tools directly uses roughly 10 times the tokens of calling them programmatically and returning a summary. The ratio is an approximate illustration, and actual savings vary with the shape of the workload.